# Four Claude Code Slash Command Patterns Compared

A Claude Code slash command is a Markdown file with optional YAML frontmatter followed by a prompt. The command-development skill, part of the plugin-dev toolkit in Anthropic's `anthropics/claude-plugins-official` repository, gives four common patterns. They differ in what each prompt pulls in when the command runs.

| Pattern | Frontmatter beyond `description` | What the body uses |
|---|---|---|
| Simple review | none | fixed text |
| Arguments | `argument-hint` | `$1`, `$2` |
| File reference | `argument-hint` | `@$1` |
| Bash execution | `allowed-tools` | `` !`command` `` |

**Fixed text.** The simplest command has one frontmatter field and a one-line prompt:

```markdown
---
description: Review code for issues
---

Review this code for quality and potential bugs.
```

**Positional arguments.** The hint documents two values, and the body places them by position:

```markdown
---
description: Deploy to environment
argument-hint: [environment] [version]
---

Deploy to $1 environment using version $2
```

**A file chosen by the user.** The `@` syntax includes a file's contents. Joined to the first argument, it includes whichever file path the user passes:

```markdown
---
description: Document file
argument-hint: [file-path]
---

Generate documentation for @$1
```

**Shell output.** An exclamation mark before a backticked command runs that command and includes its output in the prompt. This example restricts tool access to `Bash(git:*)`:

```markdown
---
description: Show Git status
allowed-tools: Bash(git:*)
---

Current status: !`git status`
Recent commits: !`git log --oneline -5`
```

Only the two argument-taking patterns carry `argument-hint`, and only the Git pattern declares `allowed-tools`.